**Q: I'm new to this. What do I need in place before I can try the Session Join Pattern example in the Zoom plugin for Claude?**

Three things. The Session Join Pattern is a working example of joining a session with the web Zoom Video SDK (the `@zoom/videosdk` package). It ships in the Zoom plugin, a partner-built Claude plugin in Anthropic's knowledge-work-plugins GitHub repository. Its prerequisites are:

1. Video SDK credentials from the Zoom Marketplace (marketplace.zoom.us).
2. A JWT token, generated server-side, which is passed to the join call as the signature.
3. A modern browser: Chrome 80+, Firefox 75+, Safari 14+ or Edge 80+.

With those ready, the example begins by importing the package:

```javascript
import ZoomVideo, { VideoQuality } from '@zoom/videosdk';
```